A managed MCP connector that people have been using in Claude Desktop on 3P can go off for many of them after one configuration edit, and for scheduled tasks as well. Only users who switched the connector on themselves keep it on. The edit that causes this is adding `"defaultState": "off"` to the connector's existing `managedMcpServers` entry. A plugin's server that matches the same entry is unaffected, since `defaultState` does not cover it.